Someone who has just one color in mind, or only an idea, and wants a matching set can get as many as eight colors that go together through a Claude plugin. The claude.com marketplace lists this tool under the name Color Palette Generator, and its developer is Pagespool. Either starting point, the lone color or the idea, is enough for it to work from.